Setting a character limit in the tool configuration seemed to do nothing for a subtitle-editing app: feature-length caption files still reached Claude in full. The developer had assumed the API would do the trimming.

With the text editor tool (`str_replace_based_edit_tool`), answering a `view` command is the application's work. It takes the path from Claude's `tool_use` request, then reads that file or lists that directory. If `max_characters` was set, which requires `text_editor_20250728` or later, the application itself shortens the file contents to that length. A minimal Python handler:

```python
import os

def run_view(tool_input, max_characters):
    path = tool_input["path"]
    if os.path.isdir(path):
        return "\n".join(os.listdir(path))
    with open(path) as f:
        return f.read()[:max_characters]
```

The output goes back through the Messages API as a new `user` message containing a `tool_result` content block, which continues the conversation.